# `options.serverManagedSettings` in `resolveSettings()`

`options.serverManagedSettings` supplies server-managed settings to `resolveSettings()`, the alpha TypeScript Agent SDK function that resolves effective Claude Code settings. The function does not fetch those settings itself, so they are included only when you pass the payload from `/api/claude_code/settings` here. The option has the type `Settings` and defaults to `undefined`. Non-restrictive keys in the payload pass through unfiltered.

```typescript
import { resolveSettings } from "@anthropic-ai/claude-agent-sdk";

// payload holds the settings from /api/claude_code/settings
const resolved = await resolveSettings({ serverManagedSettings: payload });
```